**Worked example: configuring three Claude Office add-in users from a CSV**

An admin on macOS runs `/claude-for-msft-365-install:update-user-attrs`, the command in the `claude-for-msft-365-install` plugin (anthropics/financial-services repository) that writes per-user add-in config as Azure AD extension attributes. The admin prepares `users.csv`. The first column holds each user's UPN, and the other headers are attribute keys.

```
upn,gateway_token,gcp_region
alice@acme.com,sk-live-aaa,
bob@acme.com,sk-live-bbb,europe-west4
carol@acme.com,,europe-west4
```

An empty cell skips that attribute for that user. Alice gets only a token, Carol only a region, and Bob both, which makes four Microsoft Graph PATCH calls.

The command instructs Claude to write `apply.sh` next to the CSV:

```bash
#!/bin/bash
EXT=extension_c2995f3111e74882b7a7ef9def0a0266_
{
  IFS=, read -ra keys
  while IFS=, read -ra vals; do
    upn="${vals[0]}"
    for i in "${!keys[@]}"; do
      [ "$i" -eq 0 ] || [ -z "${vals[$i]}" ] && continue
      az rest --method PATCH --uri "https://graph.microsoft.com/v1.0/users/$upn" \
        --body "{\"${EXT}${keys[$i]}\":\"${vals[$i]}\"}" \
        && echo "✓ $upn ${keys[$i]}" || echo "✗ $upn ${keys[$i]}"
    done
  done
} < users.csv
```

The admin reviews the script and runs `bash apply.sh`. The `read -a` array syntax is bash-only, so pasting the script into zsh breaks it. On Windows the counterpart is `apply.ps1`, which reads the file with `Import-Csv` and is run as `.\apply.ps1` in PowerShell.

Claude is told not to `cat` either file, which keeps the values out of the chat, and to report the ✓ and ✗ counts. If a row fails with a 404, the UPN is wrong. If it fails with a 403, the admin's `az login` lacks `User.ReadWrite.All`, and the fix is to re-consent or switch to an admin account.